**My markdown review file for a Claude eval breaks whenever a test input contains its own code block. What's going wrong?**

A line of backticks inside the case is closing your fenced block early. When you place eval case text in a markdown fence, the fence must be longer than any run of backticks in that text. A case containing three backticks needs a fence of at least four:

`````markdown
````
Why does this fail?
```
print(total)
```
````
`````

Here the inner three-backtick lines can't close the four-backtick fence, so the whole input stays inside the block. Check each case's longest backtick run instead of assuming three is always enough, since a case with four in a row needs five.